A Mac can host a self-hosted worker for Claude Managed Agents (beta), provided the worker's working directory is writable. A folder named `workspace` under your home directory fits, and the `ant` CLI accepts it through `--workdir`:

```bash
mkdir -p ~/workspace
ant beta:worker run --workdir ~/workspace
```

The read-only root volume of macOS is why `mkdir` fails for `/workspace`. If sessions will use memory stores, prepare the macOS host first, since memory stores bring further host requirements.